**Letting members allow web searches automatically in Claude for Government**

Out of the box, every web search that Claude makes in Claude Desktop or Claude Code under Claude for Government needs approval. An administrator who would rather let each member pick between approving searches one at a time and allowing them automatically can turn that requirement off. Members who want to keep approving each search can still do so afterward. The switch is **Require approval for each search**, found under Integrations on the **Config** page and on by default.